# Design note: what an agent can assume about MCP Events delivery

**Context.** An agent reacts to upstream events through the MCP Events extension (SEP-3415, created 2026-10-05), which has three delivery modes: poll (`events/poll`), push (`events/stream`) and webhook (`events/subscribe`).

**Not available from the protocol.** The extension guarantees neither event ordering, exactly-once delivery nor transactional consistency. It defines no logical clocks, no sequence numbers and no ordering constraints across subscriptions.

**Available from the protocol.**

| Mechanism | What it gives | Limit |
| - | - | - |
| Cursor (opaque stream position) | Resuming after a disconnect or crash | Replay is optional per event type |
| `eventId` | Client-side deduplication | Scoped to a subscription |
| Per-subscription order | Production order in poll and push | Best-effort for webhooks, where independent retries and concurrent requests reorder arrivals |
| At-least-once delivery | Applies in all three modes | Needs a cursor backed by a durable upstream and a client that replays from its last known cursor on reconnect or restart |

Emit-only event types are weaker. Their in-memory buffer and its cursors are lost when the server restarts, which makes them at-most-once across restarts.

**Decisions.**

1. The agent tolerates duplicate and out-of-order events.
2. The application deduplicates by `eventId`, which exactly-once processing requires.
3. Wherever order matters, the agent compares `timestamp` values, and it assumes no order between separate subscriptions.
4. For actions that need stronger guarantees, the agent reads authoritative state with a tool and does not depend on the event payload alone.

**Server side.** A server that needs more than the protocol offers can build it, because the cursor is opaque and may encode anything the server requires.